An SVG canvas of nodes and connections, carrying zoom controls and a bottom-left legend, takes up one side of the screen, and the prompt output with its Copy Prompt button runs below it. Beside the canvas, a controls panel offers view presets, layer toggles, connection type filters and a list of user comments that can each be deleted. That arrangement is the layout set out for codebase architecture playgrounds (self-contained HTML explorers) by the code map template of the playground skill, in Anthropic's Playground plugin.